**How to attach the agent toolset with the auto policy and no web access (Go SDK, Managed Agents)**

This recipe builds the `Tools` value for `client.Beta.Agents.New`, the beta call in the Anthropic Go SDK that creates a Claude Managed Agents agent.

1. Confirm the SDK version. The `auto` permission policy needs Go SDK 1.72.0 or newer.
2. Add one entry to the tool slice and fill its `OfAgentToolset20260401` variant. This gives the agent the agent toolset, which includes `web_fetch` and `web_search`.
3. Put toolset-wide defaults in `DefaultConfig`. The permission policy belongs there, and `OfAuto` selects `auto`.
4. Put settings for individual tools in `Configs`, one union entry per tool. Two entries with `Enabled: anthropic.Bool(false)` switch off the web tools.

```go
tools := []anthropic.BetaAgentNewParamsToolUnion{{
    OfAgentToolset20260401: &anthropic.BetaManagedAgentsAgentToolset20260401Params{
        DefaultConfig: anthropic.BetaManagedAgentsAgentToolsetDefaultConfigParams{
            PermissionPolicy: anthropic.BetaManagedAgentsAgentToolsetDefaultConfigParamsPermissionPolicyUnion{
                OfAuto: &anthropic.BetaManagedAgentsAutoPolicyParam{},
            },
        },
        Configs: []anthropic.BetaManagedAgentsAgentToolConfigParamsUnion{
            {OfWebFetch: &anthropic.BetaManagedAgentsWebFetchToolConfigParams{Enabled: anthropic.Bool(false)}},
            {OfWebSearch: &anthropic.BetaManagedAgentsWebSearchToolConfigParams{Enabled: anthropic.Bool(false)}},
        },
    },
}}
```

5. Pass the slice as `Tools: tools` in `anthropic.BetaAgentNewParams`.
6. Prepare the application for pauses. With `auto` in effect, a tool call can stop and wait for approval. The loop that reads the session's event stream is the place that replies, with either `allow` or `deny`.

Step 6 is part of the setup even though it lives in different code: the policy is declared on the agent, while the answers come from the application during a session.